To make a wholesale bakery's agent ask before saving files, a developer sent an update containing only the changed toolset entry. The next session could no longer look up orders.

On Claude Managed Agents (beta), `tools` (csharp, go: `Tools`) is replaced in full and never merged. The custom tool was missing from the request, so it was removed. The same rule holds when updating the tools of an existing session, which must be `idle`. Every entry worth keeping goes into the array, as in this Python value:

```python
tools = [
    {
        "type": "agent_toolset_20260401",
        "default_config": {"enabled": False},
        "configs": [
            {"name": "write", "enabled": True, "permission_policy": {"type": "always_ask"}},
        ],
    },
    {
        "type": "custom",
        "name": "lookup_order",
        "description": "Look up one order by its ID.",
        "input_schema": {
            "type": "object",
            "properties": {"order_id": {"type": "string"}},
            "required": ["order_id"],
        },
    },
]
```

Here the changed `write` policy and the unchanged `lookup_order` definition travel together.